Felix, a freelance web developer, thinks better out loud and wants to speak his prompts to Claude Code instead of typing long paragraphs. A friend sent him an old settings snippet with a single on switch, but Felix also cares whether he has to hold a key while talking or can just tap it.

Claude Code has voice dictation, and two settings turn it on. `voice` turns dictation on and also picks hold or tap mode. `voiceEnabled`, the key in his friend's snippet, is the older single-key form for turning it on.

Because Felix wants to pick the mode, `voice` is the key that fits. Both keys can go in any settings file: `~/.claude/settings.json` for user settings, `.claude/settings.json` for a project, `.claude/settings.local.json` for local settings, or managed settings.